Reading a Claude Messages API reply from the outside in, you first meet identifying fields: an `id` with the `msg_` prefix, the `model` name (for example `claude-opus-5-6`), a `type` of `"message"` and a `role` of `"assistant"`. None of these contains the answer. For that, go one level down to a block shaped like this:

```json
{"type": "text", "text": "..."}
```

Its `text` value is what Claude wrote, and the array that holds such blocks is `content`.